A travel app runs on Claude Sonnet 5.5. One endpoint rewrites flight alerts in friendlier wording and uses no tools, while another checks gate information through a tool. The developer wants both to start responding without deliberating first, and she assumes the setting she used on Claude Haiku 5.5 will work here too.

Claude Sonnet 5.5 turns off thinking with a different value. In the Messages API she sets `thinking.type` to `"between_tools"` instead of `"disabled"`, and keeps effort at `high` or lower. Claude then doesn't think up front. The two endpoints behave a little differently. The alert rewriter sends no tools, so it gets only text back. Where tools are in play, progress updates still arrive as thinking blocks, so the gate checker's code must expect that block type in the response.